**Q: My natural-language-to-SQL prompt is one long string with instructions, schema and question. What does the Claude API call look like in Python? Do I have to split it into several messages?**

No split is needed. The `generate_sql(prompt)` function in the Claude Cookbook guide "Text to SQL with Claude" (September 23, 2024) sends the whole prompt as a single user message. It uses the `anthropic` Python SDK, calling `client.messages.create` with the model `claude-sonnet-5-5` and `max_tokens=1000`:

```python
from anthropic import Anthropic

client = Anthropic()
MODEL_NAME = "claude-sonnet-5-5"

def generate_sql(prompt):
    response = client.messages.create(
        model=MODEL_NAME,
        max_tokens=1000,
        messages=[{"role": "user", "content": prompt}],
    )
    return "".join(block.text for block in response.content if block.type == "text").strip()
```

The guide sets the `ANTHROPIC_API_KEY` environment variable before creating the client.